After a merger, an identity engineer has two company login systems and several email domains. He has been test-signing in with borrowed accounts to learn where each domain sends people when they sign in to Claude.

One Compliance API call, GET `/v1/compliance/organizations/{organization_id}/settings`, replaces the testing. In each entry of the `verified_domains` setting, `idp_connection_ids` lists the identity provider (IdP) connections that the domain routes single sign-on to, in the order they were added to the domain. An empty list means that the domain routes to none.

Each ID matches an `id` in the `identity_providers` setting of the same response, so he joins the two lists. A connection can be used only while its single sign-on is enabled, which the matching entry's `sso_enabled` field reports. A listed ID alone does not prove a working route. Both settings are returned only to API keys that are not restricted to a single organization.